**Refused although the package name is free**

Sofia manages onboarding content at a Claude Enterprise company. Her new package has a unique name, yet the upload returns a 409, and nothing the API lists seems to clash with it.

The conflict can be at the skill level. Create Plugin in the Claude Plugins API (`POST /v1/organizations/plugins`) refuses a Plugin going into the organization's library marketplace when one of its skills has the name of an organization skill that this API does not list. The library marketplace is the destination used when `marketplace_id` is omitted.

The response carries `error_code` `skill_name_taken`, and `details.skill_name` holds the clashing name. Sofia has two fixes: rename the skill inside her Plugin, or remove the organization skill in claude.ai.

The Plugins API is available only to Claude Enterprise organizations without HIPAA readiness enabled.